A Safety Case is what Enterprise Frontier Safeguards (EFS) produces when automated review finds possible misuse. On Claude Models on Google Cloud (Google managed), where EFS is in beta, it appears in the platform's bucket at `gs://YOUR_BUCKET/review-cases/`. Respond within 7 calendar days, or Anthropic may take action. Responding has two steps: investigate the Safety Case, then save a response file in the same bucket at `gs://YOUR_BUCKET/review-responses/CASE_ID.json`. Replace `CASE_ID` with the Safety Case's `id`.